The developer credential and the provider credential are the two kinds of credential in a Claude Code gateway setup, where a gateway is the proxy an organization runs in front of its model provider. Each developer has a developer credential of their own, issued by the gateway or through a company sign-in. It authenticates that person to the gateway and identifies them in usage tracking. The provider credential stays with the gateway, which uses it to call the organization's provider account.